**Legacy ZDR and self-hosted Managed Agents**

Legacy ZDR is the only arrangement under which Claude Managed Agents (beta) is eligible for zero data retention (ZDR), and the exception applies only to self-hosted Managed Agents. Outside that case, the product is not ZDR-eligible. A session in Managed Agents is a stateful resource, so its transcript persists until you delete it.